**Letting people experiment while production stays reviewed**

An engineering lead at a travel company wants writers and product managers to try new wording for a booking assistant freely. She also wants a second pair of eyes on anything customers will see.

Claude Managed Agents has no built-in approval workflow on `agents.update`, so the review step belongs in how production picks a version. Production callers should always pin to an explicit agent version, and that pinned number goes under change control. In the Python SDK, with `PROD_VERSION` standing for a number read from her team's config:

```python
session = client.beta.sessions.create(
    agent={"type": "agent", "id": AGENT_ID, "version": PROD_VERSION},
    environment_id=ENV_ID,
)
```

Anyone can then create v2, v3 or v10, and those versions sit on the server with no traffic. Promotion means updating the config value that tells production callers which version to pass, and that update goes through the team's normal review process.